Science teachers describe a topic to a lesson builder and get back a 3D scene of, say, the solar system. The planets are correct but look like flat-colored balls, and the developer has started writing a long list of design rules.

A much shorter prompt may be enough. On visual tasks such as artifacts, webpages, and 3D scenes, Claude Opus 5.6 keeps its work simple unless asked for more. For a more polished result, this line goes in the `user` message that asks for the work:

```text
Make visuals look better.
```

In Anthropic's testing, adding it improved most visuals, especially illustrations and graphics. The cost is real: Claude Opus 5.6 used about 15–40 percent more output tokens, and requests took considerably longer. The lesson builder could append the line when a teacher wants a finished scene and leave it off for quick drafts.